An agricultural-equipment maker's plugin collection pulls one plugin from a second, private GitHub repository and another from a GitLab project. The developer assumed that uploading a zip of the collection would get everything checked before connecting it to Claude Enterprise. The report instead lists the first plugin's source as not found and attaches a warning to the second.

Both results match how the Plugins API's `validate_archive` endpoint works. The upload supplies the marketplace directory itself. A plugin source on GitHub outside that repository is still read anonymously, so a private one is reported as not found. Sources on hosts other than GitHub are never fetched, by `validate_archive` or by `validate_repository`. Such a plugin normally receives the warning `marketplace_validate_source_not_checked`, and its check happens when the marketplace actually synchronizes. The developer should therefore treat the GitLab-sourced plugin as unchecked until that synchronization runs.